**Q: New to all this. In plain words, what is "Claude in Microsoft Foundry," and how is it paid for?**

Claude in Microsoft Foundry is the way for Azure customers to use Claude models from within Azure. Your application calls Azure-native endpoints and uses Azure-native authentication. Payment also runs through Azure: you pay for Claude usage through the Azure Marketplace, and the usage is billed in a unit called Claude Consumption Units. Cost management happens in your Azure subscription. Claude is offered in Foundry resources under two deployment types, Global Standard and US Data Zone Standard. For a team that already works in Azure, this keeps endpoints, authentication, payment, and cost management on the Azure side.